A company that processes data for business customers may receive a Data Subject Access Request (DSAR) that is not its own to answer. The person asking is usually the customer's end user, and many processor data processing agreements direct that DSARs be forwarded to the controller. Checking who owns the request is part of the data location step in `dsar-response`, a skill that Anthropic publishes in the privacy-legal plugin of its claude-for-legal repository.